A 3D-printing service lets an agent slice models and queue jobs through in-house functions. The developer has three worries: slicing can be slow, several subagents request it at once, and the worker process gets restarted during deploys.

The Claude Managed Agents SDK session tool runner, which executes custom tool calls in Python, TypeScript and Go, has a rule for each:

- A call gets 325 seconds. Go's `ToolTimeout` changes that. For longer calls in a client that real users depend on, start from the reference custom tool loop.
- Calls run one at a time. With async tools or subagents, raise `max_concurrent_calls` if the tools can overlap.
- A tool that was running when the process died runs again.

The last rule affects the queueing function most. It has to be safe to repeat, for example by checking whether the job is already queued before adding it.